**Who handles failing CI after a thread opens a pull request?**

If CI fails or a reviewer leaves comments on a pull request from a Claude Code project, the cloud thread that opened it responds: failures get pushed fixes and comments get addressed. A reply arrives in the thread once checks are passing and the pull request is ready for you. Unless told otherwise, these threads, which run as cloud sessions, watch their pull requests with auto-fix enabled, regardless of the auto-fix setting on your other cloud sessions. Projects are available in public beta for Pro, Max, Ultra, Team, and Enterprise.